The owner of a gym chain hands Marcus a CSV of member visits and asks why people cancel. Marcus usually writes a one-off analysis script by hand for questions like this, and he would rather pass the work to Claude.

Two Anthropic API features combine to do it: the Files API, which uploads files for later reference by ID, and the code execution tool, which lets Claude run Python in an isolated Docker container. The typical workflow runs as follows:

1. Upload the CSV with the Files API.
2. Include a container upload block with the file ID in the message.
3. Ask Claude to analyze the data.
4. Claude writes and executes code to process the file.
5. Claude can generate outputs, such as plots, that Marcus can download.

The request must also include the code execution tool's predefined schema.